**Q: After I upload a plugin, does the response tell me what's inside it, such as skills or MCP servers?**

It can. Create Plugin (`POST /v1/organizations/plugins`) in the Claude Plugins API, for Claude Enterprise organizations, returns a Plugin object with `type` set to `plugin`, an `id`, and `components`, an array describing what the served version contains. `components` is null when the contents were not enumerated.

Each component's `type` is `agent`, `cli`, `command`, `hook`, `mcp_server` or `skill`, and its `name` depends on that type:

- skill, command or agent: its own name
- MCP server: its key in the manifest
- hook: the event it runs on
- CLI: its executable

`description` holds what the component declares about itself and is always null for MCP servers, hooks and CLIs.